A developer coming from another web framework proposes letting users of the Anthropic SDK for Ruby plug in their own code around HTTP calls. Her design has two callbacks, one that runs before a request goes out and another that runs after the response comes back. She wants to know if the shape fits the project.

`REVIEW.md` in anthropics/anthropic-sdk-ruby, under the repository's own rules, says reviewers report that design as Important. The item covers a middleware, or a middleware API for users, built from separate request and response hooks. The file gives the accepted shape in one line: "A middleware is an object with `#call(req, nxt)`". Her proposal is a middleware API for users, so she replaces the two hooks with an interface in which each middleware is an object that has the method `#call(req, nxt)`.